**Where a plugin usage range stops**

A range query on the beta Claude API endpoint `GET /v1/organizations/analytics/plugins` covers days up to, but not including, its end date. To cover March 2026, the end is April 1:

```
?starting_date=2026-03-01&ending_date=2026-04-01
```

The end is a UTC YYYY-MM-DD date capped at today and at 366 days past the start. With no end supplied, today is used, fixed when the first page is served and kept for the remaining pages. The parameter is `ending_date`, and it is accepted only when `starting_date` is present.